**The claude.ai tags page as a check for tag keys**

The tags page in claude.ai (https://claude.ai/admin-settings/tags) is where you compare a tag key with the tag's name. That comparison matters for project tag reports in the Usage and Cost Analytics API (beta, header `analytics-usage-cost-2026-08-24`), because grouping by a tag key that your organization hasn't created returns `400`. A separate cause produces the same status code: the organization has no access to project tags.